**My project is a web front end plus a few CI workflow files. I figured Security Guidance only cares about server-side shell commands, so would it do anything for me?**

It covers more than shell commands. The Security Guidance plugin for Claude alerts about XSS (cross-site scripting) risks when code uses `innerHTML` or `dangerouslySetInnerHTML`. It also warns about GitHub Actions injection when workflow files are edited, so it applies to your CI files if they are GitHub Actions workflows. Both are given as example warnings in the plugin's Claude marketplace listing. You would see such a warning, with specific remediation advice, before Claude's edit proceeds, and each warning appears only once per session.